Whether your application sees words or a placeholder when an agent gets guidance comes down to the consulted model's policy in Claude Managed Agents (beta; not on Amazon Bedrock). Claude Opus 4.8 delivers readable text. With `claude-opus-5-6`, only the agent gets the full advice, server-side. Certain agent models can pair only with advisors of that second kind, and no advisor exposes its thinking. On every client surface, the stand-in for hidden advice is `[{"type": "redacted"}]`.